Retry code that expects a credit token on every Claude refusal will find none for one class of request: `fallback_credit_token` is `null`, `fallback_has_prefill_claim` is `null`, and sending `fallback_credit_token` on such a request isn't permitted. The saving that the fallback credit beta offers on the Messages API, a cheaper retry on another model, comes through the resumption token in this case. The requests in question use Resumable Messages, meaning that they turn on `resumption`.